Before a hand-written Go loop asks whether Claude wants a client tool executed, it should ask whether a server-side tool simply used up its iterations. That case needs no local work. The loop skips tool execution, builds no `tool_result` blocks, and repeats the Messages API call to let the turn go on; if an earlier response had a container, its ID goes along. In the Claude Go SDK the condition is `resp.StopReason == anthropic.StopReasonPauseTurn`, and Anthropic's sample loop tests it ahead of the `tool_use` check and answers with `continue`.

```go
if resp.StopReason == anthropic.StopReasonPauseTurn {
    // pause limit omitted here
    continue
}
if resp.StopReason != anthropic.StopReasonToolUse {
    break
}
```